**A gateway that refuses all tokens during Claude Tag setup**

Rejecting everything isn't enough to pass when you connect a gateway in Claude Tag's Federated agent access. The gateway is right to refuse the token whose subject isn't your organization, but the second test token has to get a 2xx. Blanket rejection usually points to a wrong issuer, a wrong audience, a wrong key setting, or a gateway that was never given the subject of that second token. That subject is your **Control subject**, and the test is the connection check.